Trying a spreadsheet analyst built on Claude Managed Agents takes no third-party accounts, because Anthropic auth is the only credential involved. The steps are short: run `npm run dev`, point a browser at `localhost:3000`, drop `sample_data/sales.csv` onto the chat and type a question. No shell command executes until it has been approved inline. This is the getting-started path for the assistant-ui quickstart in Anthropic's claude-quickstarts repository.